**A freelancer finished their project. How do I check whether they still have access to one of our Claude artifacts and take it away?**

As an Owner on a Claude Team or Enterprise plan:

1. Open Organization settings > Artifacts.
2. Under Published artifacts, look for an artifact marked Shared outside.
3. Select "Manage outside access" from that artifact's menu.
4. Select the remove button next to the freelancer, then confirm with "Remove access" or "Remove invitation."

This screen lets you see outside people and remove them. Owners can't change someone's access level here, so removal is the action available to you.